**"Async tools" names an API feature, not a coding style**

Async tools is the name of a Messages API capability in which Claude keeps working while a slow tool runs. The term does not describe async functions in your application. A tool function written with `async def` in Python, for example, is unrelated to the feature. The beta SDK tool runner doesn't support async tools, however its tool functions are declared.